A platform engineer at a logistics company has put all her agents on one internal network and assumes that anything inside it can be trusted. She wonders whether that wall is enough. Anthropic's guide "Zero Trust for AI agents" says it should not be the main defense. Its Foundation tier for resource boundaries, the minimum viable level, is identity-based isolation of agent workloads. Every workload receives a cryptographic identity, and each service accepts connections only from callers it explicitly names. Unnecessary east-west traffic, meaning traffic moving sideways between internal systems, is blocked. Network segmentation stays as a backstop and not the primary boundary. The guide's reasoning is that an attacker who reaches a segment boundary will pivot through it if the services on the other side accept any caller from that network.